The Claude Enterprise Analytics API is one of two routes to usage and cost reports for a Claude Enterprise (claude.ai) organization. The other route is the Usage and Cost Analytics API. A Claude Console (Claude Platform) organization has a single route to such reports, which is the Usage and Cost Analytics API. That makes the Usage and Cost Analytics API the one that serves both organization types.